The "soul" of a piece comes from the topic deduced from the user's request, a quiet conceptual DNA that is woven invisibly into form, color and composition. Its aesthetic language has a separate origin: the design philosophy, the written aesthetic worldview that Claude prepares beforehand. This division of roles is laid out in the instructions of Anthropic's canvas-design skill, found in the anthropics/skills GitHub repository.